**A one-sentence recap doesn't need the planning turn's effort**

After Claude has drafted a plan at `high` effort, a short recap is routine work that can run at `low`. In Python, append an empty `system` message after the last `assistant` turn, then append the new `user` turn. The top-level `output_config` still says `high`. Below, `history` is the list of messages already sent.

```python
history.append({"role": "system", "content": [], "output_config": {"effort": "low"}})
history.append({"role": "user", "content": "Recap that plan in a single sentence."})

response = client.beta.messages.create(
    model="claude-opus-5-6",
    max_tokens=4096,
    output_config={"effort": "high"},
    messages=history,
    betas=["mid-conversation-output-config-2026-07-01"],
)
```

The pattern is per-message effort, a Claude API beta available on select models.